**Andrew Baker on Capitec's choice of Claude**

Andrew Baker, Group CIO at Capitec, explained the South African bank's choice of Claude in Anthropic's customer story on Capitec. “From a software development perspective, Anthropic was way ahead. The decision to use Claude wasn’t even a decision,” he said. The story reports that Capitec let people choose their own tools once its guardrails were in place, and that engineers chose Claude Code, with many asking for it before the bank rolled it out.